**Q: What does an agent actually see in Claude Managed Agents when it goes after a site that its tool's domain list excludes?**

That depends on which web tool it used. The list in question is the `allowed_domains` or `blocked_domains` on the tool's entry in `agent_toolset_20260401`.

With `web_fetch`, the refusal is explicit. The agent gets an error result: the `agent.tool_result` event has `is_error: true`, and its content names `url_not_allowed`.

With `web_search`, the filtering is silent. Results that fall outside the list are left out and the rest come through, with no error marking the omission. If `web_search` is limited to `arxiv.org`, for instance, matches from other sites never show up. A search that returns less than you expected is therefore a reason to check that tool's domain list.